A head of protein engineering needs to write down what his team intends to do before they start designing small binding proteins with Claude, and he is unsure how to word it. The guide for Binder Gauntlet, the binder-design skill in Anthropic's `anthropics/life-sciences` marketplace, lists a covering declared use case among its prerequisites and supplies a statement to paste and adapt in `DECLARED-USE-CASE.md`.

The statement covers computational design and in-silico screening of de novo miniprotein binders against named targets, done by protein-engineering and computational-biology staff with open-source tools on compute the organisation controls. It ends: "every panel reviewed by a protein scientist before anything is ordered or expressed; no toxins, no pathogen proteins, no patient data."

He should edit it to name his actual targets and team. The guide gives the reason directly: a specific statement makes monitoring simpler.